# Who closed the stream decides the span status

For streamed Claude API responses, the OpenTelemetry span ends together with the stream, and the side that closes it affects the status. A clean close by the Claude API, with no failure, gives the API span the status `OK`. An earlier close by the application leaves the span's status unset. Some streams never complete at all. For those, the Anthropic SDK span is `ERROR` when the stream fails and unset otherwise; one span that behaves this way is `anthropic.sessions.events.stream`.